**Retry logic for workspace creation needs one exception**

A provisioning script that resends failed requests should leave one result alone when it creates Claude Platform workspaces with an Enterprise Frontier Safeguards (EFS, beta) bucket attached: `workspace_created_incomplete` means the workspace was created, so no resend is allowed. Such a script reuses the settings from a Google Cloud Storage bucket attach in the Admin API's Create Workspace request. Their name varies by SDK: `InferenceDataPrivacy` in C# and Go, `inferenceDataPrivacy` in Java and PHP, and `inference_data_privacy` in the API itself.